A DevOps engineer clones a workshop folder, looks for a requirements.txt to install from, and finds none.

The StockPilot workshop in anthropics/cwc-workshops (`agent-decomposition`) has no such file. It is a `uv`-managed project, and its commands go through `uv run`. Dependencies come from `pyproject.toml`.

```bash
uv sync
uv run seed
uv run deploy starter
uv run stockpilot --agent starter "What's the stock for SKU-0042?"
```

`uv sync` installs or syncs the dependencies by reading `pyproject.toml`. `uv run seed` regenerates the simulated inventory data. `uv run deploy starter` deploys the starter agent to Claude Managed Agents (CMA), and it is idempotent, so the engineer can repeat it. The last command sends an ad-hoc prompt to the starter agent, here a stock question about one SKU.